Devin, a freelance developer, wrote cleanup code that sends a delete request to the address of one Zoom message box, by analogy with how he reads and renames it. He cannot find that call in the endpoint list and wonders what he missed.

In the Zoom Contact Center API inventory of the Zoom plugin (Anthropic's knowledge-work-plugins repository), the single-inbox path `/contact_center/inboxes/{inboxId}` has only GET (`getInbox`) and PATCH (`inboxUpdate`); no DELETE is listed there. Deletion appears on the collection path, alongside listing and creating:

```
GET    /contact_center/inboxes   listInbox
POST   /contact_center/inboxes   inboxCreate
DELETE /contact_center/inboxes   inboxesDelete
```

So Devin points his cleanup at `DELETE /contact_center/inboxes` ("Delete inboxes") under `https://api.zoom.us/v2`, and keeps the path with `{inboxId}` for reading and updating.